The maker of an interactive fiction game calls the Claude API directly and tries many models as narrator. Stories run long, so she wants early chapters boiled down while the latest scenes stay exactly as written. Which models let her do that?

Keep-tail compaction is the fit: older turns are summarized into a block, and recent turns follow it verbatim. On the Claude API it is a Messages API beta, enabled with the header `compact-2026-09-04`, and it supports:

- Claude Fable 5.2, 5.1 and 5
- Claude Mythos 5.2, 5.1, 5 and Claude Mythos Preview
- Claude Opus 5.6, 5.5, 5, 4.8, 4.7 and 4.6
- Claude Sonnet 5.6, 5.5, 5 and 4.6
- Claude Haiku 5.5

If she settles on Claude Mythos Preview, she should note that the Claude API is the only platform listing it for this feature.